**What `thinking.display` changes and what it leaves alone**

`thinking.display` has four possible values in the Claude Messages API: `"summarized"`, `"omitted"`, `"updates"` and `"titles"`, the last two behind beta headers. Its single effect is on the text that the thinking blocks hold. What Claude generates, what you're billed and the signature are unaffected by it. The value may also differ from one request to the next. It goes with the `"adaptive"` and `"enabled"` thinking types.

```json
"thinking": {"type": "adaptive", "display": "omitted"}
```